A build-triage bot might send messages to Claude, turn on thinking, cite the logs it was given, return structured outputs, and work with files and a shell. Each piece has support on one Amazon Bedrock endpoint: the Messages API, thinking, citations and structured outputs are supported there, as is tool use with the Text editor, Bash, Memory and Computer use tools. That endpoint, reached with `InvokeModel` or `Converse`, is `bedrock-runtime`.